Starting a Zoom meeting as its host from an iOS Meeting SDK app calls for a token that authorizes the host. A developer gets that token from the Zoom REST API token flow, not from the App Credentials page in Zoom Marketplace where the SDK key and secret are found. The partner-built Zoom plugin in anthropics/knowledge-work-plugins lists this host authorization token in its iOS reference under the variable name `ZOOM_ZAK`.